**Q: What actually happens when I type a question into Claude's analytics chat? And how do I find out what it can handle?**

Analytics chat, an Enterprise plan feature for users with analytics dashboard access, works from a set of supported queries. Claude matches your question to the closest one and runs it against your organization's pre-aggregated usage data. Two things come back. The first is a chart, table, or stat card rendered in the conversation, which you can expand, drill into, and export. The second is a brief written summary of the key trend or numbers.

To see what's available, select one of the suggested prompts, the chips below the input box. That is the fastest starting point, and you can refine from there.